The engineering head at a municipal transit agency has a worry: much of what the organization knows about its fare rules lives only inside decades-old code. He wants to move to a newer design without losing that knowledge or landing in the same position again later.

Anthropic's Code Modernization Playbook describes a sequence using Claude Code, an agentic coding tool. Teams first extract institutional knowledge from the legacy codebase. They then create understandable documentation. After that, they facilitate migration and Q&A through robust test suites.

The playbook says this process prevents the cycle from repeating, ensuring that codebases and the critical systems they power can easily migrate to more modern architectures. For the transit agency, that means doing the steps in order, with extraction and documentation coming before the migration that the test suites support. The playbook calls this kind of return knowledge preservation.